**Q: How does `hipaa-default` treat `--disallowedTools` on an ordinary Claude Desktop launch?**

A: For Claude Code's `hipaa-default` mod, a deny sent as `--disallowedTools` counts as managed where Claude Desktop starts Claude Code through an SSH host's own launcher, or where `--managed-settings` cannot be read. At any other start by Claude Desktop its reach is narrower. It holds a mod's own call where it holds the model's call, and it leaves a hook's call and a watch's poll alone. Claude Desktop's Terminal is the exception: a `run_in_terminal` call from a mod, a hook or a watch is checked against the denies that a mod's own `Bash` call meets at that start.